Marta maintains an internal fork of her company's Claude plugins and wants to add token-handling instructions to the part of the Zoom plugin that first reads a developer's request. She wonders whether that front door is the right place for them.

The Query Routing Playbook says it is not. The playbook is a reference file of the `zoom-general` skill in the partner-built Zoom plugin, kept in Anthropic's knowledge-work-plugins GitHub repository. It tells Claude to use `zoom-general` as the routing and orchestration layer, meaning the skill that decides which other skills handle a query and in what order. Its rule reads: "Do not implement product-specific logic in `zoom-general` if a specialized skill exists." Token strategy already has such a skill, `zoom-oauth`, so that work is routed there while `zoom-general` keeps to triage and architecture.